The anthropic-sdk-typescript `CLAUDE.md` asks for one logical change per PR, with a large feature split into stacked PRs. A behavior change is ported to the other SDKs with the sibling PRs linked, or the author says why it is specific to this language. The PR description says what was wrong, what changed and how the author knows it works. It lists every new public name, parameter and option, and it calls out behavior changes, wire-level changes, breaks in hand-written API, divergence from the other SDKs and anything the author could not verify.